**What's actually inside the token Claude sends my authorization server for auto-connect?**

With Enterprise Managed Auth (Claude Team and Enterprise plans), Claude connects an organization's users to your connector by presenting a signed JWT called an identity assertion. A Claude-issued one decodes to a payload like this:

```json
{
  "iss": "https://identity.anthropic.com/issuers/<issuer-id>",
  "sub": "abcdefghijklmnopqrstuvwxyz",
  "email": "alex@example.com",
  "aud": ["https://auth.example.com"],
  "client_id": "your-registered-client-id",
  "resource": "https://mcp.example.com",
  "scope": "read write",
  "aud_tenant": "your-tenant-id",
  "iat": 1790000000,
  "exp": 1790000045,
  "jti": "ABCDEFGHIJKLMNOPQRSTUVWXYZ"
}
```

Here `aud` is your authorization server's issuer. Don't assume every claim always arrives. When the customer's identity provider issues the assertion instead of Claude, it can omit `email` and `resource` and use a different lifetime. Both kinds of assertion can omit `scope` and `aud_tenant`.